**Q: A session on our Claude Code self-hosted runner failed, and all it says is `No error output reached the runner`. How do I debug with no error?**

Start with the runner's log. If it shows a `child debug log preserved at` line for that session, read the file at the path on that line. It's the debug log written by the session's child process.

Then make the next failure easier to read. If you use a wrapper script or a `command` hook, keep its stderr attached, so that you see the error output the next time a session fails. Self-hosted environments, where these runners run Claude Code cloud sessions inside your network, are in public beta on Team and Enterprise plans.